Bartholomew reviews structural calculations with a tool that calls the Claude Messages API (`POST /v1/messages`). He wants to fix by hand how many tokens go to reasoning, and his draft sets both the reasoning allowance and `max_tokens` to 4000.

Manual extended thinking, `thinking: {"type": "enabled"}`, gives him that control on models that accept this type. Its `budget_tokens` field determines how many tokens Claude can use for its internal reasoning, and larger budgets can enable more thorough analysis of complex problems. His draft breaks a rule, though: `budget_tokens` must be at least 1,024 and less than `max_tokens`, so equal values are not valid. Thinking tokens also count toward the `max_tokens` limit, which has to leave room for the answer. He raises the limit:

```json
{
  "max_tokens": 8000,
  "thinking": {"type": "enabled", "budget_tokens": 4000}
}
```